**Toggling a deployment's paused state blocks the next sync**

Someone pauses a Managed Agents deployment for a while, or resumes one, and the following sync from files is refused. On `ant` 2.18.0 and later this is expected: any pause or unpause since the previous apply triggers the refusal, including an automatic server-side pause following a failed run. Getting past it takes a review first, repeated on each occasion, to make sure no other changes were made to the resources. Only then should the Anthropic CLI's `ant apply` be rerun with `--force`.